**Thinking type on the retry: enforced or not?**

*Experienced with the Messages API, new to fallback. If my request sets a thinking type that the fallback model doesn't offer, does the call fail, or is the setting ignored?*

The call doesn't fail. Server-side fallback (beta, header `server-side-fallback-2026-07-01`) handles this silently: a fallback model that lacks your thinking type uses its own default for it. Effort level and fast mode work the same way, and none of the three produces an error to warn you. To know whether a different model was involved, look for a `fallback_message` entry in `usage.iterations`; it means a fallback model ran, and it answered if `stop_reason` isn't `refusal`. When these settings matter to your output, you can name fallback models that you have tested instead of using `"default"`.